**Q: What order does the Claude Cookbook summarization guide teach things in? Trying to decide where to jump in.**

"Summarization with Claude" (Claude Cookbook, August 7, 2024) begins with setup and data preparation, then builds from simple to sophisticated. Basic Summarization comes first, followed by Multi-Shot Basic Summarization and then Advanced Techniques. After those comes Summary Indexed Documents, which the guide presents as an advanced RAG (retrieval-augmented generation) approach. The later parts shift from producing summaries to judging and refining them: Evaluations, then Iterative Improvement, and finally Conclusion and Best Practices. The basic method is a deliberately simple Python function that calls Claude, and the guide improves on it as it progresses, so reading the basic part first gives you the baseline that later techniques build upon.